Setting `context: fork` runs a local Claude Code skill in its own subagent context, but the line does nothing in a skill that a server supplies. Claude Code disregards `context` there, along with `agent`, `background`, `model`, `effort`, `shell`, `hooks`, `paths`, `metadata`, `allowed-tools`, and `disallowed-tools`. The reason is that the content comes from the server. This restriction on frontmatter fields applies to skills from MCP servers, available in Claude Code v2.1.331 or later (v2.1.347 for claude.ai connectors).